**How often should I poll an MCP task? Can I just hardcode a tight loop?**

Use the server's suggestion when it gives one. The `Task` object in the MCP Tasks extension, defined by SEP-2663 (created 2026-04-27), has an optional `pollIntervalMs` field: the suggested polling interval in integer milliseconds. Clients SHOULD honor it so that they don't overwhelm the server.

The value MAY change over the lifetime of a task, so take it from the latest task state instead of caching the first one. Because the field is optional, your client also has to cope with a task that omits it. SEP-2663 describes the design as accepted, and the current MCP specification overrides it where they differ.